**Claude apps gateway is not the only gateway option**

Claude apps gateway is Anthropic's own self-hosted gateway for Claude Code, but Claude Code does not require it in order to work through a gateway. An organization that already runs an LLM gateway or API gateway, and finds that it meets its needs, can keep using it. In that case Claude Code is configured against the existing gateway instead of migrating to Anthropic's implementation.